**Choosing the wait before Claude Desktop's automatic restart**

Seventy-two hours, followed by 10 minutes of computer idleness, is the default wait before Claude Desktop restarts into a newer version that IT installed. That restart exists in third-party (3P) deployments that set `disableAutoUpdates` and enable it with `installedUpdateEnforcementEnabled`. An administrator who prefers a fixed deadline can give a number of hours from 1 to 72, counted from when the app finds the newer version. The trade-off is that the restart then comes at the deadline even if a person is using the computer, though a task Claude is working on can delay it. The key for this number is `installedUpdateEnforcementHours`.